To collect the data behind an analyst's one-page company snapshot, Claude is given a fixed starting sequence: profile and market data, historical financials, segment revenue where available, valuation with consensus, earnings call takeaways, and stock returns. The stock return request reads:

```
"[Company] stock price return 1 month 3 month 6 month 1 year YTD performance"
```

A peer request is added once per comparable company, and only when the user named comps. If answers come back incomplete, Claude is told to split them into narrower follow-ups. This sequence, Queries 1 through 6 with a Query 2b, is the Equity Research Tear Sheet query plan in the S&P Global tear-sheet skill.